**Shipping Claude SDK spans to a backend**

There is no Claude-specific export setting to look for. The Claude SDK (tracing is beta) writes spans into whichever OpenTelemetry provider you registered, so export is ordinary OTel setup, such as `BatchSpanProcessor(OTLPSpanExporter())` in Python. Before launching the process, point `OTEL_EXPORTER_OTLP_ENDPOINT` at a base URL; `http://localhost:4318` is a local Collector's default OTLP/HTTP port, and the exporter appends `/v1/traces`. Backends needing auth take `OTEL_EXPORTER_OTLP_HEADERS`, for example `authorization=Bearer <token>`, with pairs separated by commas. `OTEL_SERVICE_NAME` optionally overrides the Resource in code. To push pending spans from the provider:

```python
if os.environ.get("OTEL_EXPORTER_OTLP_ENDPOINT"):
    provider.force_flush()
```